Two Kubernetes clusters at an airport parking company each connect Claude privately to internal tools, and their stored credentials don't match. One cluster shows a single Secret, the other shows two. The engineer cleaning them up wonders whether something is missing.

Both layouts are normal for an MCP tunnel on Claude Platform (research preview) installed with Helm. The difference comes from the setup flow:

- **With programmatic access**, the setup component creates one Secret and names it after the release. For a release called `mcp-tunnel`, the Secret is `mcp-tunnel`.
- **Without programmatic access**, the operator creates two Secrets by hand, `mcp-tunnel-token` and `mcp-tunnel-cert`.

At teardown, after uninstalling the release and archiving the tunnel in the Claude Console, the engineer deletes whichever Secrets apply. One command names all three and so serves both clusters:

```bash
kubectl -n mcp-tunnel delete secret \
  mcp-tunnel mcp-tunnel-token mcp-tunnel-cert \
  --ignore-not-found
```